**Memory stores belong to Managed Agents, so on the Claude API I should send the Managed Agents beta plus the memory beta, right?**

That pairing gets rejected. On the Claude API, a memory store call that carries both `managed-agents-2026-04-01` and `agent-memory-2026-07-22` comes back with a 400 error. Memory stores, the beta feature that lets a Claude Managed Agents agent keep information from one session to the next, take `agent-memory-2026-07-22` on their own endpoints, such as `POST /v1/memory_stores/{memory_store_id}/memories`. When your code sets beta headers explicitly, swap `managed-agents-2026-04-01` out for the memory header on those calls instead of appending a second beta. Keep `managed-agents-2026-04-01` for session endpoints, which include attaching a memory store to a session.